Human oversight is required whenever Claude's desktop work demands perfect precision or touches sensitive user information, and the actions Claude takes, along with the logs, should always be checked and verified. Security precautions are needed too: a webpage or an image can hold embedded instructions, and no frontier AI system is immune to such attacks. The vulnerabilities in question are jailbreaks and prompt injection, and they are a known limitation of the computer use tool.